Editing the `system` prompt partway through a conversation, changing the `tools`, or rewriting an earlier message all have the same effect on Claude Haiku 5.5: a thinking block (the model's reasoning content) that follows the changed material is no longer valid. Validity depends on all content sent ahead of the block being unchanged. Code on the Claude API that sends thinking blocks back to Claude Haiku 5.5 avoids the problem by only adding new turns to the end of `messages`, a practice called keeping the conversation append-only.